A craft brewery's developer copies three capacity settings from a colleague's file into a self-hosted Claude Managed Agents server for its ordering agent, and only one of them has any relevance there. The servers differ in `store.backend`, and these settings each belong to a single backend.

For `store.backend: memory` only:
- `limits.max_active_sessions` is the most sessions that run a turn at once. It defaults to `64`, and `0` means no limit.

For `store.backend: postgres` only:
- `scheduler.max_concurrent_turns` is the most turns that one server runs at once, `128` by default.
- `scheduler.claim_poll_interval` is how often a server with a free turn slot checks the database for waiting work. It defaults to `1s`, with a minimum of `50ms`.

The developer checks `store.backend` first, and then tunes the settings from the matching list.